A verification request for a customer-linked Enterprise Frontier Safeguards (EFS) workspace on Claude Platform includes the customer's user profile ID, travels through the linked workspace and precedes any real traffic. With Amazon S3 it confirms that the attach took effect, and with Google Cloud Storage it confirms that objects arrive. The customer does the checking in their own bucket, and new objects can take a while to show up there.